A platform lead named Tomás reviews the skills and commands that his developers share in Claude Code. Some of them contain shell lines that are written inline, and he wants a way to say no to those lines at the moment the skill loads.

Claude Code 2.1.332 added a hook event for this purpose, called `PreSkillShellCommand`. A hook on this event can refuse a skill's or command's inline shell commands as it loads.

Tomás has to check versions before he shares the configuration. On 2.1.331 and older, a settings file that names `PreSkillShellCommand` opens a dialog at start. Any developer who is still on one of those versions would meet that dialog when launching Claude Code with his settings file, so he asks the team to update to 2.1.332 or later first.